# The Scheduler reference in the Zoom plugin

The Zoom plugin is a partner-built Claude plugin in the GitHub repository anthropics/knowledge-work-plugins. Its rest-api skill contains a file named `references/scheduler.md`, which calls itself the authoritative endpoint inventory for the Zoom Scheduler API. By its own account, the file mirrors the official Zoom API Hub OpenAPI document for Scheduler, and its methods and paths are generated from the `paths` object of that document.

The reference gives two addresses. The canonical OpenAPI JSON is at https://developers.zoom.us/api-hub/scheduler/methods/endpoints.json, and the base URL for the API is `https://api.zoom.us/v2`.

Three counts describe what the file covers. An operation is one HTTP method on one path, a path template is a URL pattern that may hold placeholders such as `{eventId}`, and a tag is a label that groups operations. The reference lists 21 endpoint operations, 13 path templates and 9 tags. There are more operations than paths because some paths accept several methods.

| Tag | Operations |
|---|---|
| analytics | 1 |
| availability | 5 |
| Routing Forms | 1 |
| scheduled events | 5 |
| schedules | 5 |
| scheduling links | 1 |
| shares | 1 |
| team | 1 |
| users | 1 |

Availability, scheduled events and schedules account for 15 of the 21 operations, and the other six tags hold one each.

The file also states what it is for: endpoint discovery and inventory. It points to the rest-api skill's `examples/` folder for orchestration patterns and says that the folder should not be used as the canonical source of path names.